"Nothing broke, so nothing changed," concluded the operations engineer at a solar-installation firm when her weekly invite job, which uses an API key, kept adding people to the company's Claude Console organization through January.

Something did change. On January 7, 2027, API keys lost the default ability to perform sensitive actions, such as inviting members, in Claude Console organizations. So that existing scripts kept working, Anthropic switched on a setting that lets API keys perform sensitive actions, and did so for most organizations whose keys had recently performed them. Her firm probably falls in that group, though "most" is not "all".

She should ask an admin to check the setting, since its reach goes past invitations: it also lets API keys manage admins. The recommended credential for sensitive actions is an access token, which her invite job can use in place of the key.